# Worked example: adding an OAuth MCP server to Claude Code with `claude mcp add-json`

Priya wants Claude Code to use an HTTP Model Context Protocol (MCP) server at `https://mcp.example.com/mcp`. She has registered an OAuth app in the server's developer portal with the redirect URI `http://localhost:8080/callback`, and she holds a client ID and a client secret.

`claude mcp add-json` takes the server definition as JSON. Priya places the client ID and the callback port inside an `oauth` object, using 8080 because that is the port in her redirect URI. The secret does not go in the JSON, and she passes `--client-secret` as its own flag:

```bash
claude mcp add-json my-server \
  '{"type":"http","url":"https://mcp.example.com/mcp","oauth":{"clientId":"your-client-id","callbackPort":8080}}' \
  --client-secret
```

She then runs `/mcp` and logs in through the browser.

Her colleague Tom connects to a different server whose app is a public OAuth client, one that has no secret. He uses `claude mcp add` with `--client-id` only and leaves out `--client-secret`:

```bash
claude mcp add --transport http \
  --client-id your-client-id \
  other-server https://other.example.com/mcp
```

A third colleague copies Priya's command and gets a redirect URI mismatch. His Claude Code is v2.1.229, a version that sent `http://127.0.0.1:PORT/callback` instead of `http://localhost:PORT/callback`, which servers that exact-match the registered URI rejected. Version 2.1.231 brought the `localhost` form back. He can upgrade, or Priya can temporarily register `http://127.0.0.1:8080/callback` as an additional redirect URI.